**We sign deals that depart from our standard positions, and a month later nobody remembers why. Does the Commercial Legal plugin have anything for that?**

The deal-debrief agent in Claude's Commercial Legal plugin addresses this problem. It surfaces recently signed agreements that contain playbook deviations, meaning terms that depart from the positions in your team's playbook. It then prompts the attorney to log the context while memory is fresh. The logging itself is the attorney's step, with deal-debrief finding the agreements and asking for the context. By default the agent runs weekly, on Monday morning.